**Checklist: a manual smoke test after `ant apply`**

Use this list to confirm that a Claude Managed Agents agent answers a message, working only with the `ant` CLI in a shell.

1. **Collect the IDs.** `ant apply` has run, so `claude-lock.json` has them. Find the agent's and the environment's entries under `resources`; each is named after its file (for instance `./agents/summarizer.md`) and carries an `id`.

2. **Create a session** from those IDs. Note the session `id` in the JSON output, which also shows a `status` such as `"running"`.

```bash
ant beta:sessions create \
  --agent agent_011CYm1BLqPXpQRk5khsSXrs \
  --environment-id env_01595EKxaaTTGwwY3kyXdtbs \
  --title "Summarization task"
```

3. **Open a live view** if you want to follow along. With `--format jsonl`, the stream command writes every event to stdout on arrival.

```bash
ant beta:sessions:events stream --session-id session_01JZCh78XvmxJjiXVy3oSi7K --format jsonl
```

4. **Send the test prompt** as a `user.message` event, placing the session `id` from step 2 in `--session-id`.

```bash
ant beta:sessions:events send \
  --session-id session_01JZCh78XvmxJjiXVy3oSi7K \
  --event '{type: user.message, content: [{type: text, text: "Summarize the benefits of type safety in one sentence."}]}'
```

5. **Print the exchange** after the agent has replied.

```bash
ant beta:sessions:events list \
  --session-id session_01JZCh78XvmxJjiXVy3oSi7K \
  --type user.message \
  --type agent.message \
  --transform 'content.0.text' \
  --raw-output \
  --format auto
```

In the final command, one `--type` flag is given per event type to list. The transform keeps only the text of each message's first block, and `--raw-output` removes the quotes. The test passes when your prompt appears, followed by the agent's answer.